**How to turn on computer use in Claude Desktop**

Computer use is a beta capability that lets Claude click, type, and open apps on your screen when it has no connector or other tool for the job. It runs in Claude Cowork and Claude Code inside the Claude Desktop application for macOS and Windows. Check your plan before you start: only Pro, Max, and Ultra subscribers can use it, and Team and Enterprise plans don't have access at this time.

1. Install the latest version of Claude Desktop. New downloads and updates are both at claude.com/download.
2. Launch the desktop app, go to Settings > Capabilities, and look for the Computer use section. If that page has no such section, go to Settings > System and look under This computer instead.
3. Switch on the toggle labeled **Enable computer use**.
4. Start a session in either Cowork or Claude Code from within the desktop app.
5. Give Claude a task that involves one of the apps on your machine, such as navigating an internal dashboard that has no connector.

At the last step, Claude doesn't open the app immediately. It first asks for permission to access that application, and it proceeds only after you approve. Your computer has to stay awake and Claude Desktop has to stay open while computer use is working.